# Code review: moving a Claude chat loop with manual compaction to production

The change under review is a Python chat service without tools, built on the Anthropic SDK (0.74.1 or later). It follows the manual compaction example that the Claude Cookbook published in November 2025: when `total_tokens`, the turn's input, cache and output tokens, passes a limit, the history is swapped for a summary.

```python
COMPACTION_THRESHOLD = 3000

messages.append({"role": "user", "content": user_input})
response = client.messages.create(model=MODEL, max_tokens=2048, messages=messages)
messages.append({"role": "assistant", "content": response.content})
# total_tokens is calculated from response.usage here

if total_tokens > COMPACTION_THRESHOLD:
    summary_response = client.messages.create(
        model=MODEL,
        max_tokens=4096,
        messages=messages + [{"role": "user", "content": SUMMARY_PROMPT}],
    )
    summary_text = "".join(
        block.text for block in summary_response.content if block.type == "text"
    )
    messages = [{"role": "user", "content": summary_text}]
```

**Turn handling: approved.** The user's text is appended, Claude is called, and `response.content` is stored under the assistant role before any compaction decision.

**Summary call: approved.** `SUMMARY_PROMPT`, the instruction that asks for the summary, travels as one extra user message in a new list. Only text blocks are joined, and the result becomes the whole history.

**Threshold: change requested.** The value 3000 was set low on purpose so that a short demo would show compaction firing. Real applications should use a larger number.

**Prompt wording: change requested.** This service handles technical support, and the prompt is still generic. Tailor it to the conversation type, since brainstorming, technical support and tutoring each call for their own version, and name the domain details that users care about.

**User feedback: change requested.** Nothing explains the wait during the summary call. Show a message such as "Summarizing conversation..." so people understand the pause.